Someone who wants to stop typing messages to Claude but still read ordinary written replies is looking for dictation. It converts speech into text in the message box, so the chat remains a normal text chat in which only the input method has changed from keyboard to voice. A person can use it in many languages and on any of three surfaces: the Claude desktop app, mobile and the web.